`served_version_id` and `latest_version_id` are two fields on a plugin object in the Plugins API for Claude Enterprise organizations. The first identifies the version that members are served, and the second identifies the newest version stored. A third field, `served_version_pinned`, shows whether the served version is pinned. In this excerpt the plugin is pinned to an earlier version, so the newer one is stored but not served:

```json
{
  "served_version_id": "pluginver_01Km7tL4pR9xF5sU2zV3jP6q",
  "served_version_pinned": true,
  "latest_version_id": "pluginver_01Jd5sK2nQ8wE4rT6yU1iO3p"
}
```